**Reference validation in Create Federation Rule**

`POST /v1/organizations/federation_rules`, the beta Claude API call that creates a federation rule, checks the objects that the request points to. The federation issuer identified by `issuer_id` has to exist already, and so does the service account named in `target`. Both must belong to the same organization as the rule. An invalid reference causes a 400 error. The endpoint validates the workspace reference as well.